Workload Identity Federation takes over from a legacy workspace key on Claude Platform when the workload using that key has an identity provider. Its defining property is that it needs no long-lived key. A workspace key, the older Developer API key type that acts as no one, keeps working after its creators leave. For a workload with an identity provider, the answer is federation rather than a new personal or service account key.